`client.Messages.Create` sends a basic request to the Claude API from the Anthropic C# SDK. It takes a `MessageCreateParams` object, here filled with `Model`, `MaxTokens` and `Messages`, and it is awaited to get the response. `MessageCreateParams` and `UserMessageParam` are non-beta types from the `Anthropic.Models.Messages` namespace.

```csharp
using Anthropic;
using Anthropic.Models.Messages;

AnthropicClient client = new();

var response = await client.Messages.Create(new MessageCreateParams
{
    Model = "claude-opus-5-6",
    MaxTokens = 16000,
    Messages = [new UserMessageParam { Content = "What is the capital of France?" }]
});
```